A probabilist suspects that her modest bound is provable and that a stronger one might be too. Her worry is that chasing the stronger statement could cost her the weaker result.

The siege skill of Anthropic's math-proof plugin for Claude Code covers that case. Its judge, the subagent that directs each round, keeps a ledger of claims, and one claim is the goal, set in round 1. The judge may set a new goal in a later round. In particular, once the goal is proved, the judge may raise it to a more significant statement. The proved goal then stays in the ledger as the fallback result. If two waves (batches of questions sent to workers) bring the raised goal no nearer, the judge returns to that fallback.